`/scim2/Groups` is a path of the Zoom SCIM2 API that carries two operations, according to the Zoom Plugin's SCIM2 reference in Anthropic's knowledge-work-plugins repository. A GET request lists groups and a POST request creates a group. Each operation has an identifier called an operation ID, and the two IDs differ in how they capitalize the SCIM2 part:

```
GET   /scim2/Groups   List groups      groupSCIM2List
POST  /scim2/Groups   Create a group   groupScim2Create
```